To keep only final segments of Zoom's built-in transcript, each filed by who spoke, the AI Integration example in the Zoom plugin for Claude (anthropics/knowledge-work-plugins) tests a flag before storing anything:

```javascript
const { text, speaker_id, is_final } = data;
if (is_final) {
  transcriptStore.append(speaker_id, text);
}
```

Segments whose `is_final` is not true are left unstored. The three fields `text`, `speaker_id` and `is_final` arrive through RTMS, the real-time media route, in the callback registered with `rtmsClient.on('transcript', ...)`.